In the Claude API, the configuration for a customer-managed encryption key (CMEK) is held at the organization level, and workspaces attach to that configuration instead of owning it. This organization-scoped config is called an external key. It belongs to the organization of the caller, appears in responses as a `BetaExternalKey` object, and is addressed through beta paths such as `/v1/organizations/external_keys/{external_key_id}`.